**Fetching generated file metadata from the command line**

To read the metadata of a file that the assistant produced through tool use, a shell user combines three things: the generated-file id at the end of the URL, a version header, and a compliance API key sent as a Bearer token. With the id and key stored in environment variables, the request is:

```bash
curl https://api.anthropic.com/v1/compliance/apps/chats/generated-files/$CLAUDE_GEN_FILE_ID \
    -H 'anthropic-version: 2026-10-21' \
    -H "Authorization: Bearer $ANTHROPIC_COMPLIANCE_API_KEY"
```

This command calls the Claude Compliance API endpoint `GET /v1/compliance/apps/chats/generated-files/{claude_gen_file_id}`.